**Can I send just the one setting I want to change in the Claude Desktop configuration? And can I post back the file I downloaded as is?**

Neither works. A POST to `https://api.anthropic.com/v1/organizations/desktop_config` in the Admin API replaces the whole document, so you must send `config`, `status`, and `group_settings` together, including everything you aren't changing. The only other field it accepts is `expected_version`, which makes the write fail with `409` if someone changed the configuration after your read. The downloaded file also contains `version`, `checksum`, and `updated_at`, and sending any of those returns `400`. Strip them first:

```bash
jq -e 'select(.version != null) | {config, status, group_settings, expected_version: .version}' \
  desktop-config.json > update.json
```

The key needs the `write:desktop_config` scope.